**Steps to clear "This workspace is connected to a different Claude organization"?**

*Claude Tag in Slack. Just need the fix.*

Connect a Claude account from the organization that your Slack workspace is paired with:

1. Sign out at claude.ai if your browser is signed in to a different Claude account.
2. Send a direct message to `@Claude` in Slack.
3. Select **Connect Claude account**.
4. Sign in with an account that belongs to the paired organization.

Those steps assume you want to work under the organization the workspace already uses. If your goal is to use your own Claude organization in that workspace instead, you have to ask a Slack workspace admin.